Before any candidate speedup for a Claude API workload is compared on an eval, several things should already be settled. The included changes, the excluded ones with their reasons, the budget and the cost limit are agreed first. After that the current setup is run as a baseline, decision rules are put in writing (five of them), and the plan gets its price, with the closing re-run held back. These steps form the first two stages of a measured latency search.